Private-market deal research inside Claude can begin with lists of targets, buyers and transactions, which structured research then refines. Financials and ownership can be analysed, data tables can be queried and exported, and company profiles or contacts for decision-makers can be pulled. One Claude marketplace listing claims to cover this whole range under the phrase "Run deal research end to end," and that listing belongs to the Grasp connector.